**Test connection: inputs and outputs**

**Test connection** in Claude Enterprise Inference hooks takes as input the URL and headers currently in the endpoint form, not the saved values, so stored header values must be re-entered before running it. Claude sends a synthetic prompt to the AI security server. A success reports two things: whether the verdict was allow or deny, which surfaces a deny-everything default before enforcement starts, and the round-trip time Anthropic measured for that one request on a new connection, including the handshake.